Whether an MCP client sends a custom parameter header depends on the call's arguments, not on whether the parameter is required. Once a caller supplies a value for an optional parameter, such as `"region": "us-west1"`, the header `Mcp-Param-Region: us-west1` becomes mandatory on that Streamable HTTP request. A null or absent argument is the exception and gets no header. This is the "Optional parameter present" conformance case in SEP-2243 (created 2026-02-04), and it concerns parameters whose schema includes the `x-mcp-header` marker.